An MCP (Model Context Protocol) server that no tool configuration points to is rejected when a Claude Managed Agents agent on Amazon Bedrock is updated. Each server needs an `mcp_toolset` entry in the agent's resulting `tools`; in a returned agent, such an entry has `"type": "mcp_toolset"` and `"mcp_server_name": "example-mcp"`. Up to 20 uniquely named servers fit in the list, and a new list replaces the old one completely. The beta Update Agent endpoint takes this list as `mcp_servers`, which is emptied by `[]` or `null` and kept when left out.